# The three required parameters of `client.messages.create`

In the Anthropic Python SDK, requests to Claude through Google Cloud's Vertex AI center on one function, `client.messages.create`, where `client` is an instance of the SDK's Vertex AI client class, `AnthropicVertex`. The function requires three parameters.

The first, `model`, names the Claude model that should answer, for example `claude-haiku-4-5@20251001`. The second, `max_tokens`, caps the length of the response. The third, `messages`, carries the conversation history being sent to Claude.

## Reading `max_tokens` correctly

This parameter is a safety limit, and it is best understood as a budget and not as a goal. When `claude-haiku-4-5@20251001` receives a request with `max_tokens=1000`, it writes whatever response it considers appropriate and makes no attempt to fill 1000 tokens. It stops only if the response would go past that number.

## The structure of `messages`

A conversation with Claude goes back and forth as it does in a chat application, and `messages` records that exchange. Two types of message exist. User messages hold content written by humans that you want to feed into Claude. Assistant messages hold content that Claude generated and returned to you.

In Python, `messages` is a list, and every entry is a dictionary with two keys. The `role` key is either `"user"` or `"assistant"`, and the `content` key holds the actual text:

```python
{
    "role": "user",
    "content": "What is quantum computing? Answer in one sentence"
}
```